# Briefing: how `oncall-handoff` reports on alerts and pages

The `oncall-handoff` skill in Anthropic's claude-tag-oncall plugin summarizes a rotation's alerting under the heading "Alerts and pages". Its template divides that summary into opening counts, a table, and tuning proposals.

**Opening counts.** The report gives the number of pages, how many were high-urgency, and the number of distinct monitors, set against the previous window. It splits them between business hours and off-hours, where off-hours means nights and weekends and the workday is the team's own, in channel-local time. An intake figure states how many alerts got any human response, meaning an ack, a reply or an action. The rest, in the template's phrase, "fired into silence."

**The table.**

```
| Alert | Count | Actionable? | Verdict |
|---|---|---|---|
| <monitor name> | <n> | yes / no / once | <what it meant, or a tuning proposal> <thread link> |
```

Only the monitors behind most of the fires get rows, usually a handful. One aggregate line covers the remainder: "`<k>` other monitors, `<n>` fires". An alert is "actionable" when a human did something other than acknowledge it, so an ack counts toward intake without making an alert actionable. Every row links the Slack thread where the alert was handled, plus the incident channel when one exists.

**Proposals.** A monitor that fired repeatedly with nothing actionable gets a proposal in the verdict column instead of a section of its own. The options are to tune it (stating to what), re-route it, convert it to a ticket, or delete it. Each proposal names its kind: **coverage** (a human noticed something no rule watched), **late** (the rule fired long after onset), or **noise** (fired repeatedly, ignored). The postmortem skill uses the same taxonomy for detection gaps.